`vsql-docs` is one of the skills in the VillageSQL Skills plugin, which is listed in the Claude marketplace for VillageSQL (MySQL with extensions). It answers a VillageSQL question from the published documentation at villagesql.com/docs. The skill is meant for cases where a user asks how a VillageSQL feature, extension, SQL statement, system variable or error message works.